**Q: Is it right that vendor-agreement-review measures a contract against my team's positions and not against what's typical in the market?**

Yes. This skill in the commercial-legal plugin (anthropics/claude-for-legal) tells Claude to read your practice profile at `~/.claude/plugins/config/claude-for-legal/commercial-legal/CLAUDE.md` before reading the contract, and it treats the playbook in that file as the source of truth. The standard positions it applies are, in its words, "not market standard — *their* standard." The playbook also supplies four other things: the fallbacks the team has accepted before, the terms it never accepts, who approves what, and the one deal-breaker to check first.